# Code review: routing rules for an Anthropic Messages gateway serving Claude Code

A teammate submitted these rules, written in plain text, for a gateway that Claude Code clients reach by setting `ANTHROPIC_BASE_URL`:

```text
1. Accept POST when the full URL equals /v1/messages
2. Drop every request header except Authorization
3. Collect the whole upstream response, then send it
4. Raise an alert on HEAD /api/hello
5. Leave /v1/messages/count_tokens unimplemented
```

**Rule 1 needs a change.** Claude Code posts inference requests to `/v1/messages?beta=true`, so a comparison against the complete URL misses them. Match on the path alone.

**Rule 2 needs a change.** The Anthropic Messages format requires the gateway to forward `anthropic-beta` and `anthropic-version` without modification. Keeping `Authorization` is correct, since it has to be forwarded whenever a claude.ai login authenticates the request to Anthropic, but it isn't enough.

**Rule 3 blocks the merge.** Claude Code processes streaming inference responses event by event while they arrive. If the gateway waits for the complete response before sending anything, Claude Code stalls.

**Rule 4 is noise.** `HEAD /api/hello` is a probe that Claude Code sends at startup to warm the connection on this format. The gateway is free to reject it. You won't see it from every client either, because Claude Code omits the probe when an HTTP proxy or a client certificate is configured.

**Rule 5 is acceptable.** Token counting is an optional endpoint. Without it, Claude Code falls back to estimating context usage from character counts, so the figure is an estimate rather than a count.